`ask_legora` is the single tool named under "Tools" in the Claude marketplace listing for the Legora plugin. No other tool appears there.

```
ask_legora
```

The plugin brings Legora's legal intelligence into Claude, and its listing says that Claude can ask Legora a question and receive a grounded text answer with links back to Legora.